# Worked example: moving from reported to adjusted figures

Suppose a target company's filings show a restructuring charge, a legal settlement and a gain from an asset sale. Claude is preparing an Excel data pack under the datapack-builder skill, from the investment-banking plugin in Anthropic's financial-services GitHub repository.

**Align the presentation.** The skill asks for consistent line item names across all years, standardized revenue recognition treatment and a note of any accounting policy changes. One-time charges are identified and documented, and an "Adjusted EBITDA" reconciliation is created if needed. EBITDA is earnings before interest, taxes, depreciation and amortization.

**Treat each item.** The restructuring charge is added back only if it is truly non-recurring. The settlement is evaluated for recurrence risk, as litigation costs would be. The asset sale is excluded from operating results, the same treatment that impairments receive. Three other listed adjustments could arise at another company: stock-based compensation is added back per industry standard, acquisition-related costs are added back with amounts specified, and related party adjustments are normalized to market rates.

**Record it in the adjustment schedule.** Each normalization gets an entry that states what was adjusted and why, quantifies the dollar impact by year, assesses recurrence risk and shows the calculation from reported to adjusted figures. The entry cites a page number for a document, a URL for a web source or a server reference for data from an MCP server.

**Write the formulas by name.** The skill's Python pattern stores row numbers as data is written, as in `revenue_row = row`. Complex models use a dictionary:

```python
row_refs = {
    'revenue': 5,
    'cogs': 6,
    'gross_profit': 7,
    'ebitda': 12
}

margin_formula = f"=B{row_refs['ebitda']}/B{row_refs['revenue']}"
```

Here the formula resolves to `=B12/B5`, the EBITDA margin for column B.